**`message_batch_id` (path parameter)**

`message_batch_id` is the single path parameter of the Claude API's Delete a Message Batch endpoint, as listed in the beta API reference. It is a string that holds the ID of the Message Batch to delete, and it fills the last segment of `DELETE /v1/messages/batches/{message_batch_id}`. An ID looks like `msgbatch_013Zva2CMHLNnXjNJJKqJ2EF`. The batch that the parameter names must have finished processing, and an in-progress batch has to be canceled first.